**Q: I'd love to try Anthropic's contextual retrieval tutorial on my laptop this evening. Will my machine cope, and what will it cost me?**

The Claude Cookbook guide "Enhancing RAG with contextual retrieval" (September 13, 2024) lists these system requirements:

- Python 3.8 or later
- 4GB or more of available RAM
- Roughly 5-10 GB of disk space for the vector databases
- Docker installed and running, which is optional and used for BM25 search

An evening is enough time, since the expected completion time is 30-45 minutes. Running through the full dataset was estimated at about $5-10 in API costs. If Docker isn't installed, the BM25 search part is the piece it relates to.